To get the Claude app onto a set of managed Macs from Jamf, Kandji or Microsoft Intune, a Team or Enterprise administrator begins with the `.pkg` installer file. That package goes up to the management tool, which then pushes it out to the chosen computers. This upload-and-deploy procedure is how Claude Desktop for macOS is deployed via MDM, short for mobile device management.